**Code review: response schema for Claude structured outputs (Anthropic Python SDK)**

The change under review asks Claude for an API response body using structured outputs, the feature that makes Claude's answer follow a JSON schema sent with the request.

```python
from pydantic import BaseModel

client = Anthropic()


class Payload(BaseModel):
    message: str


class APIError(BaseModel):
    code: str
    detail: str


class Metadata(BaseModel):
    request_id: str


class APIResponse(BaseModel):
    status: str
    data: Payload
    errors: list[APIError]
    metadata: Metadata


response = client.messages.parse(
    model="claude-opus-5-6",
    max_tokens=1024,
    output_format=APIResponse,
    messages=[{"role": "user", "content": "Write an API response: request req_2abc3def succeeded."}],
)
```

**On the call.** This part is correct. `client.messages.parse()` accepts a Pydantic `BaseModel` class as `output_format`, and that class defines the schema.

**On the nesting.** Splitting the body into `Payload`, `APIError` and `Metadata` works, because a model given as `output_format` can hold other models as fields or inside lists.

**On `errors`.** Our endpoint allows a null error list on success, but this declaration only describes a list. Pydantic models used with structured outputs can have an optional, nullable field that defaults to `None`, so please change the line to:

```python
errors: list[APIError] | None = None
```

With that edit, `APIResponse` has `status: str`, `data: Payload`, the nullable `errors` and `metadata: Metadata`.

**On the model.** The pull request asks whether another Opus model could be substituted. Besides `claude-opus-5-6`, structured outputs are supported on `claude-opus-5-5`, `claude-opus-5`, `claude-opus-4-8`, `claude-opus-4-7`, `claude-opus-4-6` and `claude-opus-4-5-20251101`.